# Troubleshooting: an older Claude Code keybindings file after an upgrade

These entries cover `~/.claude/keybindings.json`, the file where Claude Code keeps custom shortcuts, and habits carried over from earlier versions.

**Pressing `y` accepts a dialog that never showed `y` as an option.**
Look in the `Confirmation` block for `"y": "confirm:yes"` and `"n": "confirm:no"`. Those two bindings were defaults before v2.1.280, so a file generated by `/keybindings` before that version contains them, and upgrading leaves them active. Claude Code dialogs accept and cancel through `confirm:yes` and `confirm:no` whether or not the question is yes-or-no, which is why a bare letter bound there acts on dialogs that don't list it. Delete the two lines to end the behavior. Dialogs that do display `y` and `n` as their keys keep working, because they read the letters directly.

**`Ctrl+E` no longer explains the command on a permission prompt.**
That feature came from the `confirm:toggleExplanation` action, which existed before v2.1.257. It was bound to `Ctrl+E` by default and showed a model-generated explanation of the command on Bash and PowerShell permission prompts.

**A key bound to `confirm:previousField` or `permission:toggleDebug` does nothing.**
This is expected. Neither action has a default key, and Claude Code doesn't respond to either one. Naming them does not make the file invalid, so the lines can stay without breaking anything, although the key will trigger no response through them.

Edits to the file are detected automatically, so you can test each fix without restarting Claude Code.